A graduate student closed her laptop in the middle of a long debugging conversation with Claude and wanted to pick it up the next morning where it had stopped.

Claude Code 0.2.93 added exactly that, letting users resume conversations from where they left off with either command:

```bash
claude --continue
claude --resume
```

The same release gave Claude access to a Todo list that helps it stay on track and be more organized. One condition came later: version 0.2.100 made db storage optional, and when db support is missing, both `--continue` and `--resume` are disabled. If neither flag works for her on 0.2.100, missing db support is a cause to check.